Two failures land on Tomás's desk on the same morning. An analyst's request to fetch a file from Cloud Storage came back 403, and so did a recruiter's request to open a document in Google Drive. Both went through Claude using the same Google identity, so he expects one fix.

The identity is a federated connection in Claude Tag's federated agent access, and the API that answered points to the cause. Cloud Storage is a Google Cloud API, and those accept the `https://www.googleapis.com/auth/cloud-platform` scope that the token exchange always requests. The OAuth scope isn't the cause there, so Tomás checks the IAM permission or a VPC Service Controls perimeter. The Google Drive, Calendar, and Gmail APIs need an OAuth scope of their own, so for the Drive failure the cause is the scope. A federated connection can't reach that API, and Drive needs connecting another way.